**Add managers: removing a Claude Tag channel manager**

The **Add managers** control on a channel's page in Claude Tag admin settings also removes channel managers, the people delegated to configure Claude for an assigned Slack channel. Its list shows the current managers first, each with a check mark. Selecting a member who was added directly, or a group that was added, takes that entry off the channel. Removal leaves the member's access level and any other custom roles untouched, but the manager cards on the channel's Configure page disappear for them.